The canvas-design skill, published by Anthropic in anthropics/skills, calls clean layout "non-negotiable for professional execution." Regardless of text scale, nothing falls off the page and nothing overlaps. Every element must be contained within the canvas boundaries with proper margins. Claude is told to check carefully that all text, graphics and visual elements have breathing room and clear separation.